**Event-driven video subscription in the Zoom Video SDK for Windows**

The Zoom Video SDK for Windows is a C++ library for building custom video applications. The `video-sdk/windows` skill of the partner-built Zoom plugin, in the GitHub repository anthropics/knowledge-work-plugins, states that video subscription in this SDK must be event-driven and manual: the application subscribes to a participant's video when the SDK reports an event.

The skill's pattern uses a delegate, a class that receives SDK callbacks, declared as `class MainFrame : public IZoomVideoSDKDelegate`. It overrides five callbacks: `onSessionJoin`, `onUserJoin`, `onUserVideoStatusChanged`, `onUserLeave` and `onSessionLeave`. Those callbacks subscribe to or unsubscribe from users' video canvases.

Subscribing uses the Canvas API. The canvas comes from the user object and is attached to a window handle, `videoWindow_`, of type `HWND`. The call returns a `ZoomVideoSDKErrors` value:

```cpp
IZoomVideoSDKCanvas* canvas = user->GetVideoCanvas();
if (canvas) {
    ZoomVideoSDKErrors ret = canvas->subscribeWithView(
        videoWindow_,
        ZoomVideoSDKVideoAspect_PanAndScan,
        ZoomVideoSDKResolution_Auto
    );
}
```

The local user and remote users are handled in different callbacks. In `onSessionJoin()`, the class obtains the video helper from `sdk->getVideoHelper()`, calls `startVideo()` on it, and then subscribes to self video with the user that `sdk->getSessionInfo()->getMyself()` returns.

Remote participants arrive through `onUserJoin(IZoomVideoSDKUserHelper*, IVideoSDKVector<IZoomVideoSDKUser*>* userList)`. The handler walks `userList` with `GetCount()` and `GetItem(i)` and subscribes only to remote users. The skill says always to exclude the current user from these subscriptions, which it does by storing the result of `getMyself()` in `myself` and testing `if (user != myself)`.